An operations engineer runs a LiteLLM proxy for several internal tools, including a database migration helper built on Claude. The helper drops its connection whenever Claude reasons for a long time before answering, and the team's workaround is to split questions into tiny pieces.

LiteLLM's OpenAI-format routes, such as `/chat/completions`, remove the empty stream events that the Claude API uses to keep a connection open during thinking. One fix is enough, and there are three to pick from:

* Give the client a higher timeout.
* Send requests to LiteLLM's `/v1/messages` route.
* On a LiteLLM proxy, add a keepalive setting to the configuration file.

Because the engineer controls the proxy, the third option needs no edits to the helper itself. The setting is `sse_keepalive_ping_interval_seconds`, placed under `litellm_settings`:

```yaml
litellm_settings:
  sse_keepalive_ping_interval_seconds: 15
```